**Q: I built a server with `createSdkMcpServer()` and put it in one agent's `mcpServers`, which I understood was the way to do it. Now I get a warning and the tools are missing. What happened?**

That placement is out of date. Version 0.3.327 of the Claude Agent SDK for TypeScript deprecated putting `createSdkMcpServer()` servers in an agent's `mcpServers`. Such a server is ignored with a warning, while the other options still apply, which explains why everything else works and only those tools are gone. Move the server to the top-level `mcpServers` option. Be aware of what the move does: a server at the top level gives its tools to the main session. The deprecation concerned the servers that `createSdkMcpServer()` creates, which are MCP (Model Context Protocol) servers defined through the SDK.